**`CLAUDE_CODE_WORKFLOW_PREFIX_STAGGER_MS` in Claude Code**

Setting `CLAUDE_CODE_WORKFLOW_PREFIX_STAGGER_MS` to `0` disables the stagger in workflow fan-outs:

```
CLAUDE_CODE_WORKFLOW_PREFIX_STAGGER_MS=0
```

Claude Code 2.1.229 (August 12, 2026) added that stagger for sibling agents sharing the same prompt prefix. Its purpose was to let subsequent agents read the cached prompt prefix rather than pay for it again.